The dbt plugin for Claude, available in the Claude marketplace, names three kinds of work that it supports on a dbt project. Users can browse the project's models, sources and lineage. They can query metrics from the dbt semantic layer. They can also trigger jobs on the dbt platform, working directly from Claude in each case.